On Friday a water-utility customer leaves a field-notes summarizer, promising to answer a pending safety question "sometime next week." The vendor's developer would prefer to close the workspace today and let the answer arrive later.

A late answer may go unread. When a platform deletes the user profile of an Enterprise Frontier Safeguards (EFS) customer on Claude Platform, open Safety Cases are handled before anything is archived. After stopping every request that carries the user profile ID, the vendor has the utility respond to its open Safety Cases and waits until they close. The reason is the bucket: archiving a linked workspace detaches it, and once it is detached, Anthropic might not read a response. Archiving can't be undone, so the workspace stays unarchived until the cases have closed and needed files are saved.